`injection_location` fields merge individually when a Claude Managed Agents `environment_variable` vault credential is updated. The object's `header` and `body` booleans say where the secret is substituted in outbound requests, and an update changes only the ones it includes. Sending the value below disables body substitution and leaves `header` unchanged. For a running session, the update takes effect on the session's next operation.

```json
{ "injection_location": { "body": false } }
```